**Worked example: from no organization to a working routing rule in Claude for Government**

Dana is the tenant administrator of a new Claude for Government deployment. The agency's main email domain is verified and single sign-on is connected. She continues through the tenant setup wizard.

**Organizations.** The step lists no organization, which means Anthropic did not create one for her. Routing needs a destination, so at least one organization must exist first. Dana completes the **Add organization** form and creates one called Headquarters.

**Seats and spend caps.** She enters a number in the seat-count field, which applies to the first seat tier only (seat tiers set each person's spend limits). A spend cap is optional, and she leaves it for now, knowing that caps can be adjusted on the tenant Billing page. She plans to visit the full Seats page after setup for per-tier control.

**Routing.** A routing rule determines the organization a person lands in on signing in, and a newcomer whom no rule matches is unable to sign in. One rule from the main domain to the main organization suffices at the start, so Dana fills in the form:

* **If**: **Anyone with email domain**, with the agency's domain picked in the second field
* **Then place in**: Headquarters
* Click **Add rule**

**The effect on Dana.** Her own address uses that domain, so the rule covers her as well. The next time she signs in, she is placed in Headquarters as a User, and she remains a tenant administrator.